What is the output token ceiling, how much is left under it, and when does it refill completely? A Claude API response answers these in order with a maximum for any rate limit period, a remaining count rounded to the nearest thousand, and an RFC 3339 timestamp. The headers that carry those three values, in the same order, are:

```
anthropic-ratelimit-output-tokens-limit
anthropic-ratelimit-output-tokens-remaining
anthropic-ratelimit-output-tokens-reset
```